**`slack.workspace_id` in Compliance API remote sessions**

`slack.workspace_id` is a nullable string in the sessions returned by the Compliance API's `GET /v1/compliance/apps/sessions/remote`, which lists Cowork sessions running in Anthropic-managed cloud environments. It sits inside the `slack` object, which describes a Claude Tag session's Slack conversation and is null when `product_surface` is not `claude_tag`. The field holds Slack's identifier of the workspace, such as `T0123ABCD`. Where the conversation is recorded under a Slack Enterprise Grid and not under one of its workspaces, it holds the Grid's identifier, such as `E0123ABCD`. When neither is recorded, the value is null.